No claim, damages or other liability falls on a font's Copyright Holder when it arises from using the font files, being unable to use them, or other dealings in them. No express or implied warranty comes with the files either, whether of merchantability, fitness for a particular purpose, or noninfringement of copyright, patent, trademark or other right; they are supplied "as is". These terms form the disclaimer of the SIL Open Font License Version 1.1, found in the third-party notices of Anthropic's anthropics/skills repository.